The address `api.markifact.com` is the destination of the Markifact connection bundled with a Claude marketplace plugin for paid advertising. That connection comes together with a pair of components, one named `ads` and one named `getting-started`. These three pieces make up the listed contents of the Ads by Markifact plugin, which Markifact makes.